A team lead has staff with different levels of access in Filevine. One junior colleague can open only some of the records, and the lead asks whether linking that colleague's account to Claude would let him see more than he does today.

The listing for the Filevine API Connector in the Claude marketplace addresses this. The connector uses the Filevine API as its underlying interface, and Claude performs operations through it while respecting the permissions and access available to the connected user, meaning the person whose Filevine access the connection uses.

Two limits apply. Claude can perform only supported Filevine API operations, and it does so within what the connected user is allowed. When the junior colleague is the connected user, his permissions are the ones respected.